**Troubleshooting: a "removed" member still has access to a Claude Code Security scan project**

*Symptom.* The Compliance API feed at `GET /v1/compliance/activities` contains a `claude_code_security_scan_project_member_updated` activity with `action` set to `"member_removed"`, yet the person can still open the scan project.

*Background.* This activity type is recorded when a person's access to a Claude Code Security scan project is granted, changed or revoked. The person is identified by `member_id` and the project by `scan_project_id`. The possible actions are `"member_added"`, `"member_role_changed"`, `"member_removed"` and `"unspecified"`.

*Likely cause.* The person became the project's owner. A member who takes over ownership is also logged as `"member_removed"`, and that person keeps access as the owner.

*How to check.* Look in the feed for a `claude_security_scan_project_ownership_transferred` entry, which is the activity that records the change of owner. If it shows that this member became the owner of the project, the removal entry reflects the handover and no access was lost.

*Related surprises in the same activity type.*

- **The `role` field is missing.** This optional field holds the role granted to the member, which is full, view_triage, or view. It is omitted for revocations.
- **The `access_via` field is missing.** This optional field describes how the actor, meaning whoever made the change, was authorized to make it. It is absent when no project relationship was involved, as with an automated change. Events recorded before the field was introduced leave it out as well, so an entry without `access_via` was not necessarily automated.